**Worked example: interpreting two snapshots of the RBAC Group order**

An administrator at a Claude Enterprise organization uses the beta Claude Code Managed Settings API to call `GET /v1/organizations/claude_code/managed_settings/rbac_groups` on Monday and again on Friday. The endpoint lists RBAC (role-based access control) Groups that have Claude Code managed settings, highest precedence first. The letters below stand for group IDs.

On Monday the list shows A, B and C, all with an `rbac_group_status` of type `active`.

On Friday the list shows A, D, B and C. A and D are `active`, B is `unknown`, and C is `deleted`.

**Why B and C have a newer `updated_at`.** D entered the order ahead of them, so the number of groups ahead of each grew by one. That is a change of position, and `updated_at` records the latest change to either a group's settings or its position. A still has no group ahead of it, so its position is the same.

**Why C is still present.** The status `deleted` means that C is no longer one of the organization's RBAC Groups. The endpoint keeps listing deleted groups that have settings. C's settings remain in `rbac_group_order`, but they match no member.

**What B's status says.** The value `unknown` means that the API could not check at that moment whether B is still an RBAC Group of the organization. It does not say that B was deleted.

**How many entries to count.** Friday's list has four groups with settings. The default settings are not among them, because this endpoint leaves them out.